A developer writing a homework helper wants students' worksheets to reach Claude as whole files. So far he has pasted extracted words into the prompt, and he is unsure where in a request an actual PDF belongs.

With the Claude Messages API, a PDF goes in a `document` content block inside a message's `content` list. The block's `source` says where the PDF comes from, and three kinds exist: a URL, base64-encoded data carried in the request itself, or a `file_id` obtained by uploading to the Files API.

Which kinds he may use is determined by the platform. Amazon Bedrock, for example, takes base64 sources only, and on Microsoft Foundry a `file_id` source needs a Hosted on Anthropic deployment. Among the kinds available, he chooses by where the worksheet is, how large it is and how often it is used.